**`BetaLocalFilePolicy` doesn't fit my setup. Am I stuck with it for browser toolset uploads in Anthropic's Python SDK?**

No, you can supply your own. The `file_policy` option of the browser toolset (`browser_toolset_20260801`) accepts a `BetaFilePolicy`, and `BetaLocalFilePolicy` is only the implementation that the SDK ships. To write a custom one, implement `BetaFilePolicy` and build on `beta_check_upload_path(path, roots)`.

Pass the result as `file_policy` when you construct your driver. The SDK runs it on `file_upload` calls before your `confirm` callback and before the call reaches the driver, and an exception from the policy refuses the call. If you leave `file_policy` unset, uploads are refused and download paths stay hidden. Swapping the policy later means building a new toolset and a new runner.